A replacement user profile for an Enterprise Frontier Safeguards (EFS) customer is an exception on Claude Platform: as long as the platform serves the customer, their profile shouldn't change. Where a replacement is needed, the platform stays within the limit on changes. Order matters for a customer who keeps zero data retention (ZDR). Deleting the old profile removes its eligibility mark, which also covers ZDR, so the customer first moves to a new, approved user profile.